**Q: Managed Agents with PDF input: which platforms, which models?**

PDF support through Managed Agents is available for all Claude models on four platforms: the Claude API, Claude Platform on AWS, Claude Models on Google Cloud (Anthropic managed) and Amazon Bedrock. It is always on, so no setting is involved. Of the four, Amazon Bedrock is the one with a condition: it takes base64 sources only, meaning the PDF is supplied as base64-encoded data. The remaining platforms, which are Amazon Bedrock (bedrock-runtime), Claude Models on Google Cloud (Google managed) and Microsoft Foundry, list PDF support for the Messages API and have no Managed Agents entry for it.